**Getting Cowork and Claude Code transcripts through an API**

*Is there a programmatic way to see which sessions our users ran in Cowork or Claude Code, and read what happened in them?*

Yes, through Anthropic's Compliance API. Use a Compliance Access Key (`sk-ant-api01-...`) that holds the `read:compliance_user_data` scope. With it you can list the sessions your users run in Claude apps and agents, Cowork and Claude Code among them, and retrieve the transcripts. The same scope also retrieves claude.ai chats, files, and projects.

A primary owner or organization owner creates the key on the API settings page in claude.ai. For Claude Enterprise organizations, local session transcript content is not captured while the Compliance API is off, so transcripts from such a period can't be retrieved later.